**Q: I was told to switch our workspace to US inference in the Claude Console, but the dropdowns are greyed out for me. Am I on the wrong page?**

First confirm the location. The settings are on the Data residency page, `platform.claude.com/data-controls/residency`. If the **Data controls** page opens instead, find its **Data residency** section. From there:

1. Pick the workspace in the dropdown beside the **Data residency** heading.
2. Under **Inference geo**, choose the permitted geos in **Allowed** and the fallback geo in **Default**.
3. Click **Save**, then **Confirm**.

If you're in the right place and the menus are missing or disabled, your role might not allow the change, so ask an organization admin to make it. On Claude Models on Google Cloud (Anthropic managed), both settings are always read-only.